**What a stdio-only v2 MCP server can leave out**

An MCP (Model Context Protocol) server that runs only over stdio does not need `express` ^5.1.0, `@types/express`, or the adapters `@modelcontextprotocol/express` ^2.0.2 and `@modelcontextprotocol/node` ^2.1.1. Removing them leaves `@modelcontextprotocol/server` ^2.3.1 and `zod` ^4.2.0 as the runtime dependencies, with `@modelcontextprotocol/client` ^2.3.1 still installed as a dev dependency. These version ranges are the ones in the template package.json of the Node/TypeScript SDK v2 guide, found in Anthropic's mcp-builder skill.